**Showing users Claude's reasoning ahead of the answer**

When Claude reasons through a problem before replying, an application has something that it can put on screen ahead of the answer. It can present a summarized form of the reasoning piece by piece while the Claude API delivers it, then follow with the answer itself. The user sees the summary first and the reply second. This approach is known as streaming thinking summaries, and it builds on the Claude API's thinking feature on models that support thinking.